Multiagent orchestration carries beta status on every platform where Claude Managed Agents offers it: the Claude API, Claude Platform on AWS, Claude Models on Google Cloud (Anthropic managed) and Amazon Bedrock. The feature lets one agent coordinate others within a session, and its beta header is `managed-agents-2026-04-01`. Amazon Bedrock has a narrower version: the agent's `multiagent` block takes only the `coordinator` type there, and neither the `multiagent_20261001` type nor advisor models are available.